**Where exactly does the request ID live when I use `client.messages.stream()` in the Anthropic Python SDK? I planned to take it from the final message.**

It lives on the stream object, and the name has no leading underscore. A message assembled from a stream raises `AttributeError` if you read `_request_id` on it, so inside the `with` block use `stream.request_id`:

```python
from anthropic import Anthropic

client = Anthropic()

with client.messages.stream(
    max_tokens=1024,
    messages=[{"role": "user", "content": "Say hello there!"}],
    model="claude-opus-5-6",
) as stream:
    print(stream.request_id)
```

The general rule for `_request_id`, which the SDK sets from the `request-id` response header, is to read it on the top-level object that a method returns, such as the message from a non-streaming `client.messages.create()` call. Nested objects raise the same `AttributeError`.